`Enable Claude Tag in Slack`, the switch on the Slack page of Claude Tag's admin settings, is what an admin uses after launch to limit Claude Tag to a pilot channel. The limit is needed because pairing covers the whole Slack workspace. Instructions that say "Respond in all channels" refer to this switch. Check the text beneath it first: if it reads "Off: Claude stops responding in channels," the switch can't limit Claude Tag this way, and blocked channel patterns are used to keep it out of specific channels.